**I'm nervous about letting an assistant touch my CRM. What does lead-finder do before it adds prospects there?**

Under the output template of the lead-finder skill in Anthropic's Small Business plugin, Claude writes to the CRM only after an explicit yes, and only after saying exactly what will happen. That means the number of companies and contacts, the name of the tag, and confirmation that nothing existing gets modified. The template's example uses HubSpot:

```
Ready to add to HubSpot: 47 companies and 39 contacts, tagged
"prospect-list-2026-07". Nothing existing gets modified. Say go and I'll create them.
```

The reason the template gives is that a bad bulk import takes hours to unwind, and the owner has no way to preview it themselves.